**List Work Items endpoint (Claude API, beta)**

List Work Items is a beta endpoint of the Claude API that returns the work items in an environment. It is an HTTP GET request:

```
GET /v1/environments/{environment_id}/work
```

The single path parameter, `environment_id`, is a string that identifies the environment whose work items you want. On the Claude API the call is authenticated with the environment key as a bearer token, and a Claude API key is rejected.